**Q: I thought every MCP SEP needed a Working Group's sign-off. Can one get to review without it?**

It can, if the Core Maintainer group sponsors it. SEP-3398, the Model Context Protocol (MCP) release cycle proposal accepted on 2026-10-14, provides this as the second sponsorship path. The Core Maintainers agree to sponsor the proposal and designate one Core Maintainer to represent the group. That person records the sponsorship decision, consults the relevant Working Groups, and submits the ready SEP to the SEP review queue, the same one used for proposals sponsored by a Working Group.

On this path no separate Working Group approval is required, though the relevant groups are still consulted.